**Q: I swapped `type` to `computer_toolset_20260801` and left my screen width and height in the tool definition. Now the request is rejected. Why?**

The toolset version of Claude's computer use tool doesn't accept the old fields. Remove all five: `name`, `display_width_px`, `display_height_px`, `display_number` and `enable_zoom`. Each one is rejected. An earlier entry looked like this:

```json
{
  "type": "computer_20251124",
  "name": "computer",
  "display_width_px": 1024,
  "display_height_px": 768,
  "display_number": 1
}
```

The minimal replacement in `tools` is:

```json
{"type": "computer_toolset_20260801"}
```

With no display dimensions declared, Claude returns coordinates in the pixel space of the full-display screenshots it receives. Any resizing and coordinate scaling lives in your application code.